A marketing analyst keeps her company's customer data in a BlueConic CDP. She spends her afternoons working in Claude and would like to ask questions about that data in the same conversation.

The BlueConic plugin, listed in the Claude marketplace, is made for this. It connects Claude to her BlueConic CDP and lets her explore her tenant's data, meaning the data in her company's own BlueConic instance. Claude reaches that data through MCP tools, which are operations Claude can call, and the plugin generates those tools dynamically instead of shipping a fixed set.

To start, she opens the BlueConic listing at claude.com/marketplace/plugins/blueconic and selects "Add to Claude", which opens in a new tab.